**Troubleshooting: HTTP 400 when retrieving Message Batch results**

**Symptom.** A script asks the Claude API for the output of a Message Batch, a group of requests handled by the Message Batches API. It expects a `.jsonl` file with one result per line but gets HTTP status 400.

**Step 1: Reproduce the call by hand.** Run the request against `api.anthropic.com` and look at what comes back:

```bash
curl https://api.anthropic.com/v1/messages/batches/$MESSAGE_BATCH_ID/results \
    -H 'anthropic-version: 2026-10-21' \
    -H "Authorization: Bearer $ANTHROPIC_API_KEY"
```

**Step 2: Read the code in the body.** Look for the field `error.details.error_code`. That is where `GET /v1/messages/batches/{message_batch_id}/results` reports its specific error codes. Piping the error body through `jq -r '.error.details.error_code'` prints the value.

**Step 3: Compare it with the listed codes.** Three are named for this endpoint, and each arrives with status 400:

- `organization_on_hold`
- `cmek_key_disabled`
- `claude_code_key_creator_not_member`

If the field holds `organization_on_hold`, for instance, record that exact string. A log entry that says only "400" cannot separate it from `cmek_key_disabled` or `claude_code_key_creator_not_member`.

**Step 4: If nothing matches.** The endpoint is not limited to those three codes. Any Claude API method can also return the general HTTP errors, so the script needs a branch for failures outside the list.

**A different situation.** When the file does download and one line has a `result` of type `errored`, a single request in the batch failed. Use that line's `custom_id` to find which request it was.